At the end of a quarter, a customer success manager has two write-ups due. One sums up what she accomplished, and the other records what her team agreed in its account review meetings.

Two agents in the Glean plugin for Claude line up with these tasks. The activity-analyzer agent analyzes user activity data to categorize it by priority, identify patterns and extract accomplishments, which suits her summary of her own work. The meeting-analyzer agent searches and analyzes meeting transcripts to extract decisions, action items and key discussion points, which suits the record of the reviews. They differ in their input: activity-analyzer works on user activity data, and meeting-analyzer works on transcripts. Both come with the Glean plugin, which is listed in the Claude plugin marketplace on claude.com.